`zoom_events_exhibitors:read:admin` is a Zoom classic OAuth scope, meaning a named permission that an app requests, in the Zoom Events group. The classic scopes reference in the Zoom plugin of Anthropic's knowledge-work-plugins repository describes it as "View exhibitor information for an event". Three APIs are associated with it: Get an exhibitor, List sponsor tiers and List exhibitors.